**Sessions stored without an IAM role on Amazon Bedrock**

A Managed Agents session (beta) on Amazon Bedrock that has no IAM role is a case you cannot bring about with any request. The session object still has a way to represent a session stored in that state. The field that normally carries the `aws_role` object with the role's ARN is null for it, and for no other session. That field is `execution_identity`.